**Q: I want to test how well Claude sorts items into categories. I figure the prep work is writing test cases and polishing my prompt. Right?**

Half right. Per the Claude Cookbook RAG guide of July 2, 2024, the two steps before running a classification evaluation on Claude are developing your test cases and consulting Anthropic's guide to developing test cases. Building a strong input prompt is not one of those two steps. The guide's recorded evaluation covered this exact mix-up: an answer generated by Claude 3 Haiku named test cases and a strong input prompt, and the judge, Claude 3.5 Sonnet, marked it incorrect because it left out Anthropic's guide to developing test cases.